Code that parses Claude usage reports finds its counts in each row's `usage` object: `uncached_input_tokens`, `cache_read_input_tokens`, `output_tokens`, `total_tokens`, `requests`, `server_tool_use.web_search_requests`, and `cache_creation`, which contains `ephemeral_1h_input_tokens` and `ephemeral_5m_input_tokens`. Beside `usage`, a row carries `group`, `starting_at` and `ending_at`. The rows sit in `data`, next to the top-level fields `has_more`, `next_page` and `data_refreshed_at`. This is the response shape of `GET /v1/organizations/analytics/usage` in the Usage and Cost Analytics API (beta).